# Archived keys and archived values in project tags

With project tags, a beta feature managed through the Claude Admin API (beta header `ce-project-tags-2026-10-09`), both a tag key and an individual value can be archived. A tag key is the name of a tag, such as `team`, and a value is what a project holds under that name. Archiving surfaces as three different `400` error codes. Like many `400` and `403` errors from this API, they use the standard error shape and put the code in `error.details.error_code`. Most other errors, `404` among them, carry no `details` object at all.

**The key itself is archived.** The code is `tag_key_archived`. It describes the key, not the value that you sent.

**A value is archived, and the key takes only values on its list.** The code is `tag_value_not_on_list`, which means that the value isn't active on the list. The same code appears for a value that was never added. Add a missing value, and have an owner restore an archived one.

**A value is archived, and the key takes any value.** Such a key still keeps a list, and a value archived on it returns `tag_value_archived`. Use another value. You can't check that list in advance: listing or adding values on an any-value key returns `tag_key_not_list`, and values are set directly on a project without being added first.

Archiving is also a remedy. A list has a limit on active values, and `too_many_listed_tag_values` (`400`) reports that the list has reached it. An owner can archive values in claude.ai.

One neighbouring code is unrelated to archiving. `invalid_tag_value` (`400`) says that the value breaks one of the rules for values, so it has to be replaced with one that follows them.